What the code is for points to an authentication method on Claude Platform on AWS. A script, or work done during local development, is a simpler integration path, and an API key can authenticate it with no request signing. Access that should tie into existing AWS IAM roles, policies and auditing calls for the enterprise-native path instead. That path is request signing with Signature Version 4, known as SigV4.